Finding out which model is answering in a Claude chat takes only a glance at the right spot. On mobile, look at the top of the screen; on the web or in Claude Desktop, look under the text input. The displayed name is also clickable, so a user who wants a different available model can click it to bring up the model selector.